**If an AI agent does the editing, I'd guess Descript users end up making fewer edits per video. Is that what happened with Underlord?**

The numbers Descript reported point the other way. Users of Underlord, Descript's Claude-powered editing agent, made nearly 50% more edits per export than non-agent users. They also exported at an 8.6% higher rate, a figure that is rounded to 9% in the case study's summary. Anthropic's Descript case study reads these results as suggesting that Underlord deepens the creative process rather than replacing it. That reading fits Descript's stated intent for Underlord to act as a co-editor while the user stays in control.